The `updated_at` filters (`gt`, `gte`, `lt`, `lte`) of the Claude Compliance API's `GET /v1/compliance/apps/code/artifacts` can drive an incremental export, one that fetches only Artifacts updated in each time window. Such an export should use a generous overlap margin between windows and dedupe the results by `id`. Adjacent windows that do not overlap silently miss items whose index update lagged their publish, since the filters match an eventually-consistent index.